Grace runs litigation support at an insurer where emails to outside firms carry a set subject format, a particular signer, and a quarterly budget question. She wants drafted check-ins to follow those habits.

The oc-status skill in the litigation-legal plugin, from Anthropic's GitHub repository anthropics/claude-for-legal, reads all three from the plugin's configuration file, `~/.claude/plugins/config/claude-for-legal/litigation-legal/CLAUDE.md`. The subject line follows the house convention in its outside counsel directive style. The fallback subject is:

```
[Matter: [matter name]] — Weekly status update
```

The signoff, with name, role and contact, comes from the file's signer default for outside counsel directives. The budget cadence, whether monthly, quarterly or on-request, comes from its budget posture. Grace records her subject convention, signer and quarterly cadence in that `CLAUDE.md`.